# Review: a help desk runbook for Claude for Government sign-in problems

A tenant administrator reviewed four lines from a draft runbook for the agency's Claude for Government tenant.

> **Draft:** To keep someone out, click Clear on their Rejected sign-ins entry.

Remove this. **Clear** deletes that one record of a refused attempt, and **Clear all** deletes every entry, but the person is not blocked by either. Another refusal simply produces a new entry.

> **Draft:** "We couldn't find an organization for that email." means a routing rule is missing.

Incorrect. The message is about the domain: it isn't a verified domain of any active tenant. The step should read "verify the domain under Domains." Add that all users see this message until Anthropic finishes setting up the tenant, and that the Anthropic representative is the contact if no administrator can sign in.

> **Draft:** "Login timeout. Please sign in again." means the user was too slow.

This misses the cases that need an administrator. The page can come up right after sign-in at the identity provider when the SAML response falls outside its validity period or carries the wrong audience. List both checks: the clock on each identity provider server the agency runs, and the audience value in the provider, which should be set to the tenant's **SP Entity ID / Audience**.

> **Draft:** For Email address missing, ask the user to retype their address.

The missing address is the one that the identity provider should have sent. Replace the step with two options: add an email attribute or claim in the provider, or name it under Attribute mapping.